After clicking through a trial setup by hand, the platform engineer at a car-sharing service wants to script it for the GitHub Actions repositories that call the Claude API. Her worry is that scripting means working out a second set of settings.

It does not. With Workload Identity Federation (WIF), which lets a workflow swap its GitHub identity token for a short-lived Anthropic access token, the federation issuer and federation rule take the same values whether they are typed into the Claude Console wizard or sent to the Admin API. The issuer, for example, is this in both cases:

```json
{
  "name": "github-actions",
  "issuer_url": "https://token.actions.githubusercontent.com",
  "jwks": { "type": "discovery" }
}
```

Rule values such as `subject_prefix`, `audience`, `oauth_scope` and `token_lifetime_seconds` carry over equally. On either route, each rule should match only the workflow runs she intends to trust.